**Late result as a whole `user` message (async tools, Claude Messages API)**

A late result is a `tool_result` block sent for a call that was earlier answered with `status: "running"`. It can be the only content of a `user` message when Claude's last response ended the turn, which shows as a `stop_reason` of `end_turn` with no tool call. The exception is an empty response, after which the result can't be the whole message. A response that has a server tool call or an MCP connector call with no result yet is a separate case with rules of its own.